# Which Claude product handles the job? A decision guide

Several Claude capabilities belong to a specific application. Start from the task, then confirm the product and its conditions.

**You are responding to the other side's revisions on an agreement.** Use Claude for Word. Its edits to a counterparty's markup appear as tracked changes, listed together in one place, and you decide on each edit by accepting or rejecting it.

**You need a complete presentation quickly.** Use Claude for PowerPoint. It now works on several slides at once, which gets the full deck back to you sooner.

**You want to pass a file to a server and keep what comes back.** This is possible in Claude Desktop on third-party (3P). Check two things about the server: it should be one of your managed Model Context Protocol (MCP) servers, and it should be an HTTP server. For those servers, you can send files and save the files they return.

**You want to work across several Google accounts from your phone.** Multiple connected Gmail, Google Calendar, and Google Drive accounts work in the iOS and Android apps. They also work on claude.ai and in the desktop app. The condition to check is your plan, because the feature is in beta on Free, Pro, and Max.

The first three tasks each point to one named product: Claude for Word, Claude for PowerPoint, or Claude Desktop on 3P. The fourth spans web, desktop, and mobile.